For one experimental call, the author of a Go-based meeting-minutes bot has abandoned the typed client, marshalled the request body by hand and spliced in a nested object that the params struct has no field for. The duplicated code is awkward to maintain.

The Anthropic Go SDK offers a request option for this case. `option.WithJSONSet(path, value)` adds an undocumented field to the request body. The path uses sjson syntax, in which a dotted string such as `some.json.path` names a nested location in the JSON.

```go
// params is an anthropic.MessageNewParams value
message, err := client.Messages.New(context.TODO(), params,
	option.WithJSONSet("some.json.path", map[string]string{"my": "object"}),
)
```

The path and the map here are placeholders for the bot's own field and value. The model, messages and `MaxTokens` stay in the typed `anthropic.MessageNewParams` struct, and only the extra field travels through the option.